**Q: New to the Claude API here. When I look up a model, what do the naming fields actually look like? A real sample would help me.**

The example response of the Get a Model endpoint (`GET /v1/models/{model_id}`, part of the Claude Models API) describes Claude Opus 5.5. Trimmed to four of its fields, it reads:

```json
{
  "id": "claude-opus-5-5",
  "display_name": "Claude Opus 5.5",
  "lifecycle": "active",
  "line": "opus"
}
```

The `id` is the model identifier, written in lowercase with hyphens, while `display_name` gives the name in readable form. In this example `line` has the value `"opus"` and `lifecycle` has the value `"active"`. The full response includes further fields, among them `capabilities` and `created_at`.